Two-legged and three-legged are the two types into which the Zoom plugin's OAuth guide sorts Zoom's four flows. In a two-legged flow no user is involved and the app acts on its own; Server-to-Server (S2S) OAuth and Chatbot are of this type. In a three-legged flow a user authorizes the app; User OAuth and Device Flow are of this type. The Zoom plugin is a partner-built Claude plugin in anthropics/knowledge-work-plugins.